**Q: I usually sit around babysitting a pull request until the checks go green. If I use Claude Code on desktop, do I have to stay on that task for it to keep working on the PR?**

You can move on. Anthropic's February 20, 2026 announcement describes working on one task in a Claude Code session, opening a pull request (PR), and then starting a new task. Claude Code keeps monitoring the original PR in the background and attempts to fix continuous integration (CI) failures. The aim is that the PR is ready to merge, or has been merged automatically, by the time you switch back. PR monitoring is for code hosted on GitHub, and auto-fix and auto-merge are options that you enable.